# Decision guide: Claude Fable 5.2, Opus 5.6, Sonnet 5.6 or Haiku 5.5

All four of these Claude models have a 1M-token context window and a 128K-token maximum output, so size limits on synchronous requests don't separate them. They differ in price, latency, thinking and knowledge.

| Model | Input / output per million tokens | Latency | Thinking | Default effort | Reliable knowledge cutoff |
| :-- | :-- | :-- | :-- | :-- | :-- |
| Claude Fable 5.2 | $8 / $40 | Moderate | Adaptive (always on) | `high` | Jun 2026 |
| Claude Opus 5.6 | $4 / $20 | Moderate | Adaptive (always on) | `medium` | Oct 2026 |
| Claude Sonnet 5.6 | $2 / $10 | Fast | Adaptive (always on) | `medium` | Oct 2026 |
| Claude Haiku 5.5 | From $0.10 / $0.50 | Fastest | Adaptive | `medium` | Jun 2026 |

Adaptive thinking means the model chooses how much to think, steered by the effort parameter; the defaults shown apply on the Claude API.

**No strong constraint, or long agentic work.** Begin with Claude Opus 5.6, the model to start with for most workloads. It is built for long-running agentic coding and knowledge work such as multihour coding agents, large refactors, complex systems engineering, vision-heavy workflows and computer use.

**Speed or price dominates.** Claude Sonnet 5.6 is rated Fast at half the Opus 5.6 price, and Claude Haiku 5.5 is the fastest and cheapest. The ratings are comparative: real latency varies with prompt length, output length and thinking effort.

**Recent knowledge matters.** The reliable knowledge cutoff marks the date through which a model's knowledge is most extensive and reliable. Opus 5.6 and Sonnet 5.6 reach four months later than Fable 5.2 and Haiku 5.5.

**Comparing Fable 5.2 with Opus 5.6.** Fable 5.2 costs twice as much per token, and a test at default settings runs it at `high` effort against `medium`.